Ignoring letter case when checking a returned value, and never listing two values that are identical except for case, are the two habits that guard against one quirk of Claude 5.5 and earlier models (Claude Mythos Preview included). With the enum `["Conversation Topic 1", "Conversation Topic 2", "Conversation topic 3"]`, such a model might write `"Conversation Topic 3"`, turning the lowercase t into T. Nothing flags it: completion is normal and `stop_reason` holds no special value. This structured outputs quirk is known as enum value capitalization.